Blank cells appeared in the admin table of a model-railway parts shop. The developer had wiped a supplier login token from an old snapshot of her agent's notes, and now that row has no file name either. She suspects a bug in her rendering code.

Her code is fine. The agent runs on Claude Managed Agents with a memory store (public beta), and the snapshot is a memory version, the immutable record that each mutation creates. She ran this Python SDK call:

```python
client.beta.memory_stores.memory_versions.redact(version_id, memory_store_id=store.id)
```

Redaction clears four fields: `content`, `content_sha256`, `content_size_bytes` and `path`. Every other field stays, so the actor and the timestamps still show who acted and when. Her table should expect redacted rows to lack a path, size and hash. The token itself belongs in a vault `environment_variable` credential, never in a memory.